**Changing where Claude Code truncates MCP descriptions**

When an MCP server's instructions run past 4,096 characters, Claude Code shows Claude only the text before the cut. The same cap covers tools that load upfront, while tools discovered on demand through tool search get 16,384 characters. One setting moves both caps, and it moves them to the same value: choosing 8192 gives server instructions more room but shrinks the allowance for search-loaded tool descriptions. That setting is the environment variable `CLAUDE_CODE_MAX_MCP_DESCRIPTION_LENGTH`, which needs v2.1.280 or later. Some servers that Anthropic hosts at `api.anthropic.com` are passed through in full whatever its value.